At a trade-show booth, the makers of a beekeeping logbook app print a QR code that lets apiary owners agree to pay for their own Claude usage. The first visitor who scans it gets through. Everyone after that sees an error page and never lands back in the app.

Claude Platform OAuth linked billing, a beta feature, treats the `request_uri` behind an approval link as disposable. It works once, and it expires 10 minutes after you create it. When someone opens one that is used or expired, the approval page displays an error and doesn't send the browser back to your app, so no callback arrives.

A printed code should point to the app's own page instead. That page makes a new pushed authorization request for each owner, then sends them to approve with the fresh `request_uri`.